A contracts manager at a software company keeps renewal dates in a spreadsheet, and last quarter a vendor agreement rolled over because nobody noticed the cancellation date. She wants something that checks the contract repository for her and tells the team what is coming due.

Renewal Watcher (`renewal-watcher`), a Claude Managed Agent template in Anthropic's GitHub repository anthropics/claude-for-legal, is built for this job. It scans the contract repository for upcoming renewal deadlines and cancel-by deadlines, meaning the last dates on which a contract can be cancelled. It then cross-references what it finds against the team's playbook. Three kinds of contract get flagged: those with upcoming deadlines, those that deviate from the playbook, and those that hit an escalation trigger. The result is a written alert report. The template is a starting point that her platform team adapts and deploys behind its own workflow engine.